An interactive fiction studio plans a "watch it again" button that plays a finished scene back with the original typing rhythm. The developer pulls the session's history to get the text fragments and finds only whole messages.

Nothing was lost by mistake. In Claude Managed Agents (beta), live previews consist of `event_start`, which announces an upcoming event, and `event_delta`, which carries incremental text. Neither one is persisted. They exist on the live stream and nowhere else, so `GET /v1/sessions/{session_id}/events` doesn't return them, and no session thread's event history contains them either.

What the history does offer is the buffered `agent.message`, the authoritative record of each reply. The studio can build its playback from that full text and animate it in the client. Reproducing the real fragments would require the game to record them itself as they arrive, and because previews are best effort, that recording might hold only a prefix.